**Do background watchers need their own command rules?**

Nadia is responsible for what her company's operations agent may execute on staging machines. She has already written permission rules for shell commands. Now the agent starts scripts that watch logs in the background, and she worries that this second route bypasses her rules.

Those watchers come from the built-in `Monitor` tool in the TypeScript Agent SDK. It runs a background source and delivers each event to Claude; with the `command` field it runs a script and emits one event per stdout line. When `Monitor` runs a command, it follows the same permission rules as the `Bash` tool. A script such as `tail -f app.log` started through `Monitor` is therefore subject to the rules Nadia already wrote.

That guarantee concerns `command`. The alternative `ws` source, which opens a WebSocket and requires Claude Code v2.1.195 or later, runs no command, so Nadia reviews its WebSocket permissions separately.